**Keeping a file from loading as an action template**

To leave a TypeScript file in `agent/custom_scripts/actions` without the email-agent demo (anthropics/claude-agent-sdk-demos, Actions Specification v2) treating it as an action template, start its name with an underscore. Renaming `archive-old-newsletters.ts` to `_archive-old-newsletters.ts`, for example, excludes it. Files without the `.ts` ending are ignored as well. The rule comes from the method that empties the template map, reloads every qualifying file and hands back the configs as an array: `ActionsManager.loadAllTemplates()`, whose signature is `async loadAllTemplates(): Promise<ActionTemplate[]>`.